Only one pairing of event type and delta type produces visible output when a Go program prints Claude's reply as it streams. In the loop shown here for the Claude API Go SDK, everything else matches no case and is skipped. The pairing is a content block delta event carrying a text delta, named `anthropic.ContentBlockDeltaEvent` and `anthropic.TextDelta`, and the text is printed from the delta's `Text` field.

```go
event := stream.Current() // inside for stream.Next()
switch eventVariant := event.AsAny().(type) {
case anthropic.ContentBlockDeltaEvent:
    switch deltaVariant := eventVariant.Delta.AsAny().(type) {
    case anthropic.TextDelta:
        fmt.Print(deltaVariant.Text)
    }
}
```